Lost access to a Google account is fixed from Claude's list of your connectors at claude.ai/customize/connectors/yours. The first remedy is a fresh Google sign-in, started from the option the Google Drive row displays in this situation, **Reconnect**. For an error that returns repeatedly during reconnection, the next remedy is to choose **Disconnect** and set up the Google Drive connector's connection anew.